**Put `defer_loading` next to `type` on the browser toolset. Rejected. Where does it go?**

It goes inside `configs`, on each member. The `browser_toolset_20260801` entry for the Claude API's browser use tool doesn't accept `defer_loading` at its top level. `configs` is keyed by member name (`navigate`, `read_page`, `screenshot` and so on), and each member's value can hold `enabled` and `defer_loading`.

One constraint applies once you move it: every enabled member must have the same `defer_loading` value. If `navigate` and `read_page` are both enabled and their values differ, the API returns `invalid_request_error` before Claude runs. So you can't defer some enabled members while loading others; set the field consistently across all the members that are enabled.